**The 5-minute delay after rotating a cloud-managed secret**

After you rotate, revoke, or disable a secret, Claude Code's self-hosted Agent Proxy may keep sending the old value for as long as 5 minutes. Likewise, a new version that `latest` points to on Google Cloud arrives within that window. The cause is caching: the proxy holds each fetched value for 5 minutes. It applies to the managers that the proxy reads directly, which are AWS Secrets Manager and Google Cloud Secret Manager. Secrets in a different manager reach the proxy through a root script that copies each one into a file.